# Decision Guide: Which Confluence Endpoint Finds the Pages You Need?

The confluence-api skill in Anthropic's claude-tag-plugins repository documents several ways to locate pages in Confluence Cloud. The choice depends on what is already known.

**You want a filtered list across pages.** Call `GET /api/v2/pages`. It filters by `id` (comma-separated), `space-id`, `status` (`current`, `archived`, `deleted` or `trashed`) and `title`, and it accepts `body-format`, `sort`, `cursor` and `limit`. The largest `limit` is 250. Sorting is by `id`, `created-date`, `modified-date` or `title`, and a leading `-` makes the order descending, as in `sort=-modified-date`.

**You know the space.** Call `GET /api/v2/spaces/{spaceId}/pages`, with `depth` set to `all` or `root`.

**You want what sits one level below a page.** Call `GET /api/v2/pages/{id}/direct-children`, which returns direct children of any type, including pages, whiteboards, databases and folders. The `GET /api/v2/pages/{id}/children` endpoint is deprecated and returns child pages only.

**You need to go deeper.** Call `GET /api/v2/pages/{id}/descendants`. Here `depth` is a number from 1 to 10, and the default is 2.

**You want the path above a page.** Call `GET /api/v2/pages/{id}/ancestors`. The chain runs from the root down to the parent and leaves out the page itself.

**You need a CQL search.** The endpoints above all belong to v2, under `/api/v2/`. CQL search belongs to v1, which sits under `/rest/api/` together with the legacy endpoints.